**Claude for Teachers and FERPA-covered accounts in a domain claim**

Claude for Teachers and FERPA-covered accounts don't receive the emailed data download link when a Claude Enterprise domain claim closes accounts on an organization's email domain. To keep a copy, these users must export and download their data before choosing "Start fresh" (the option that moves nothing to the workspace) or before the deadline passes. Claude for Teachers exports from Organization settings > Data and privacy. FERPA-covered accounts export from Settings > Privacy. Anyone unable to export should contact Support before picking Start fresh or before the deadline.